Reaching Claude through a cloud platform from Rust means using the client made for that platform in the beta Anthropic Rust SDK. For Claude Models on Google Cloud (Google managed), enable the `vertex` Cargo feature and then write:

```rust
use anthropic::platforms::vertex;

let client = vertex::ClientBuilder::from_env()
    .region("global")
    .project("my-project")
    .build()?;
```

Other platforms start with the same two steps: enable the Cargo feature that belongs to the platform, then import the matching module from `anthropic::platforms`.